**Overriding `constraints/iam.allowedPolicyMemberDomains` on an EFS project**

`constraints/iam.allowedPolicyMemberDomains` names entire organizations and nothing smaller, which leaves no way to enter individual accounts in it. Customer-owned storage on Google Cloud for Enterprise Frontier Safeguards (EFS, in beta) needs specific accounts allowed, and one of the two available options works in this order on the bucket's project:

1. Enforce `constraints/iam.managed.allowedPolicyMembers`, listing your own organization together with the required accounts.
2. Override `constraints/iam.allowedPolicyMemberDomains`.